**Q: Which tools can't be defined inline with `inline-tools-2026-09-15`? We'd like to switch on browser control only after the user asks for it.**

Browser use is one of the two excluded tools, and computer use is the other. During this Claude API beta, neither can be defined in a message, meaning you cannot put its definition in a `tool_addition` block by value.

You can still introduce either one mid-conversation. Declare it in the `tools` array, which stays the same from the first request onward, and then add it by reference in an appended `role: "system"` message when the user asks. The `inline-tools-2026-09-15` header covers by-reference changes, so `mid-conversation-tool-changes-2026-07-01` is not needed for that step.